Restoring a self-hosted Claude Managed Agents backup brings back whichever key signed workers' tokens at backup time. When that key has since been replaced, remove the restored copy so that the server generates a fresh one at startup. With Docker Compose, run this in the old release's Compose directory:

```bash
echo "DELETE FROM store_config WHERE key = 'worker_token_key';" \
 | docker compose exec -T postgres sh -c 'psql -U "$POSTGRES_USER" -d "$POSTGRES_DB"'
```

Kubernetes users connect to the server's database as its role and execute that `DELETE` on `worker_token_key` directly.